The SDK middleware is one of two ways to perform client-side fallback, in which a Messages API request refused by Claude Opus 5.6 is sent again to another model from the caller's side. The other way is retry code that the developer writes. Fallback credit, a beta feature, applies to the models permitted as fallbacks for Claude Opus 5.6, namely `claude-opus-5-5`, `claude-opus-5`, and `claude-opus-4-8`.